Strict isolation between brands, together with tokens that are each limited to the user's own organization, is what one Claude plugin for marketing agencies states about its access model. The plugin handles all of an agency's brands over a single connection while, by its own description, keeping them separate. This claim comes from the Claude marketplace listing for Abency.